**Briefing for finance and platform teams: Claude in Microsoft Foundry**

**Status.** Anthropic announced that Claude models are generally available in Microsoft Foundry, hosted on Azure.

**Billing.** Customers receive a single consolidated invoice. There is also a conditional benefit: for eligible customers with a Microsoft Enterprise Agreement, Claude usage draws down a Microsoft Azure commitment. Both conditions apply, so the drawdown is not described as available to every customer.

**Administration.** Claude runs in the customer's Azure environment under the authentication, billing and governance controls that teams already use. Anthropic calls the offering Azure-native and says it works with existing Azure identity, networking and governance controls.

**What enterprise customers reported.** Two statements published with the announcement bear on reliability and security, and both are the customers' own claims.

Bolt addressed capacity: "Running Claude models on Azure has given us the sustained throughput and reliability our enterprise customers expect. The combination of frontier model quality and enterprise-grade infrastructure is what makes Bolt viable for the Fortune 500."

A customer in the nuclear field addressed security and time saved. It said that between Anthropic and Azure it gets "the best capabilities in the world" and "the best security in the world", which it called "exactly what nuclear needs". It credited the combination with compressing a safety analysis that would have taken 200 human days into a single day.